**How can I see whether delaying Social Security helps my plan without asking for a new report every time?**

Use the interactive scenario explorer that Claude Opus 5.5 builds with your financial model. It lets you switch strategies on and off and watch the probability distribution of outcomes move in response. If delaying Social Security is one of the modeled strategies, toggling it shows its effect on that distribution.

The explorer also has adjustable assumptions for returns, inflation and spending, so you can test how sensitive the plan is to each. What it shows is modeled from the inputs you provided, so talk with a qualified financial professional before acting on a strategy.